The effort-mixing line in Anthropic's coding benchmark is a calculation, not a run: it connects the results of Claude Opus 5.5 alone at `low` and at `medium` effort, as if a share of tasks went to each. Claude Opus 5.5 with Claude Haiku 5.5 subagents on Claude Managed Agents was compared with that line at its own cost. It passed 0.5 percentage points more with a delegation prompt (interval 2.3 fewer to 3.2 more) and 1.1 more without (1.2 fewer to 3.3 more). Both intervals include zero, so the result is neither above nor below the line.